# How Far Back the S&P Global Earnings Preview Looks

Each kind of data in the `earnings-preview-single` skill (S&P Global plugin, `anthropics/financial-services`) has its own lookback window. This timeline runs from the shortest window to the longest.

**Last 60 days: company news.** A mandatory Kensho Grounding search, "[TICKER] [company name] recent news developments", covers this span. Claude is to log the date, headline and potential earnings impact of material items such as M&A, product launches, executive changes, regulatory actions, partnerships, legal developments and tariffs, plus any other event that could affect the upcoming earnings print or forward guidance.

**Last 90 days: estimate revisions.** The search "[TICKER] earnings estimates consensus EPS revenue upcoming quarter" is used to record the direction of estimate revisions over this period, together with consensus earnings per share (EPS) and consensus revenue.

**12 months: earnings dates.** Past earnings dates inside the 12-month price window come from `get_earnings_from_identifiers`. They annotate the stock chart and are written immediately to `/tmp/earnings-preview/earnings-dates.csv` under the columns ticker, earnings_date, call_name and source.

**5th quarter back: the year-ago comparison.** Year-over-year (y/y) growth for Q3 2025 depends on Q3 2024, which is why the skill pulls 8 quarters of segment data instead of 4. When the API response lacks the prior-year quarter, Claude must not estimate or invent it, and the report says "y/y not available".

**8 quarters: financial line items.** Calls to `get_financial_line_item_from_identifiers` with `period_type="quarterly"` and `num_periods=8` retrieve `revenue`, `gross_profit`, `operating_income`, `ebitda`, `net_income` and `diluted_eps`.